Raúl, a data analyst, gets long answers from his Claude Code bot on Discord, and they arrive as several messages cut mid-sentence. He wants cleaner breaks.

Splitting is needed because Discord rejects messages over 2000 characters. The Discord plugin controls it through three keys in `~/.claude/channels/discord/access.json`:

```jsonc
"replyToMode": "first",
"textChunkLimit": 2000,
"chunkMode": "newline"
```

`textChunkLimit` is the threshold at which a reply is split, and 2000 is the hard ceiling. `chunkMode` picks where the cut falls: `length` cuts at the limit, and `newline` prefers paragraph boundaries, which is what Raúl wants. `replyToMode` sets threading on the chunks: `first`, the default, threads only the first chunk under his message, `all` threads every chunk, and `off` sends them standalone. He can change any of these with `/discord:access set <key> <value>`.